**Q: I remember the Anthropic Go SDK getting the ability to delete Admin API keys in December. After upgrading I can't find it. Did I imagine that?**

Your memory is right, but the feature was short-lived. Version 2.22.0 of the Anthropic Go SDK (2026-12-14) added reading, updating and deleting Admin API keys. It also added listing Admin API keys, filtering the API key list by type and principal, and the `key_type` field.

One week later, version 2.26.0 (2026-12-21) removed the endpoint that deletes Admin API keys, which is why deletion is missing after your upgrade. Any code written against versions 2.22.0 through 2.25.0 that deletes an Admin API key relies on that removed endpoint and needs to drop the call.